Where to click and what to type are values an application must read before performing an action from Claude's computer use toolset, `computer_toolset_20260801`. A click position appears as `coordinate`, such as `[512, 742]` for `left_click`, and keyboard text appears as `text` for `type`. A `screenshot` call can arrive with just `{}`. In each case the arguments sit in the `tool_use` block's `input` object.

```json
{
  "type": "tool_use",
  "id": "toolu_01Ppr3sZ3TnE9m6VUu4RyH2K",
  "name": "type",
  "toolset_name": "computer",
  "input": { "text": "pictures of cats" }
}
```